Renée sells handmade lamps, and her worry about delegating email is that a furious message from a big spender will get a refund she never agreed to.

The refund-denial example in the ticket-deflector skill, part of Anthropic's Small Business plugin, tells Claude not to do that. It says not to draft a refund because the customer is a good one and the email is angry. In its made-up case, the customer has 11 prior orders and has referred two others, yet her purchase is fourteen months old against a 60-day policy. The example states: "Eleven orders is a reason to handle her carefully, not a reason to invent an exception the owner never wrote."

An exception is still possible, but it is the owner's call, made after reading the draft. Renée would see a reply that follows her written policy and could then choose to bend it.